**Amazon Bedrock and other providers: search query handling**

With Amazon Bedrock as the inference provider for Claude Desktop on third-party (3P), Anthropic does not receive search queries under any web search option. With Microsoft Foundry, the Anthropic API, Claude Platform on AWS, Claude Models on Google Cloud (Anthropic managed), or a gateway, a query counts as conversation content and follows the data handling for that provider. Provider-side search on Google Cloud's Agent Platform is covered by Google's web search page.